Keeping an agent's searches and fetches to chosen sites, or away from others, is a one-time setting in Claude Managed Agents (beta). Use `allowed_domains` or `blocked_domains` for that; `max_content_tokens` and `user_location` are configured the same way. Do not plan on `max_uses`, `citations` or `cache_control`, which are unavailable. Rather than riding along with every request, as on the Messages API, the supported fields go on the `web_search` and `web_fetch` entries of the agent toolset's `configs` array.